**Reaching the envelope of a list response**

Normally the wrapper around listed Claude API results is out of reach of a filter in Anthropic's `ant` CLI, because the GJSON path is evaluated against each result separately. A path such as `{id,name}` therefore needs no step into an outer array. To address the entire page, add `--format raw`, the one format under which `--transform` runs on the envelope. Paths written for one mode start at a different level than paths for the other, so pick the format before writing the path.